# Worked example: one lint config, many repositories

A developer has to move all of a team's services onto a new lint config. The goal is bigger than one session and keeps generating tasks, which is the situation Claude Code Projects are meant for. A project is one conversation in which Claude starts a thread for each task, and the feature is in public beta on Pro, Max, Ultra, Team, and Enterprise plans.

**State the rule once.** The developer puts the branch to target in the project's instructions. All new threads start with those instructions, so the rule doesn't need repeating for each repository.

**Send the batch.** In the project conversation, the developer writes:

> Bring every service up to the new lint config. Start without asking me to confirm.

For a single goal across many repositories, Claude can run one thread per repository, and each one gets its own pull request.

**Leave.** The threads run in parallel. They are cloud sessions, because the developer hasn't let Claude run any of them on the laptop, and so they continue once the lid is closed. On the train home, the developer checks on them by phone and steers one of them.

**Come back.** The Overview pane shows which threads have finished, which pull requests are ready for review, and which thread wants an answer. Any thread that needs the developer appears under **Waiting on you**.

**Add a schedule.** If part of this work should recur, the developer can ask Claude in the same project to set it up as a cloud scheduled task.